# Strong and Weak Openings in an Earnings Update

The best-practices guide of the earnings-analysis skill, part of the earnings-reviewer plugin in Anthropic's anthropics/financial-services repository, contrasts good and bad ways to open a quarterly earnings update.

**Headlines.** A good one names the company and quarter, gives the main takeaway or driver, and states a view such as a rating action or price target (PT).

| Example headline | Verdict in the guide |
|---|---|
| "Tesla Q3'24: Cybertruck Ramp Ahead of Plan - Raising Estimates, PT to $285" | Good |
| "LVMH Q4'24: Fashion & Leather Resilient, Wines Weak - In-Line, Reiterating Buy" | Good |
| "Nike Quarterly Update" | Too generic, no takeaway |
| "Company Reports Earnings" | States the obvious, no analysis |
| "Q3 Results Analysis" | No company name, no view |

**Opening analysis.** A weak report says "strong performance" and attaches no number, which the guide treats as a mistake. A strong report begins with its conclusion: whether results beat or missed expectations, and whether estimates move up or down. It sizes the variance, as in "beat by $120M or 3%", and explains why results differed from expectations.

**The view.** A weak report leaves the PT alone after a material estimate change, or never ties the quarter to the investment case. The guide's rule of thumb is that when estimates change by more than 5%, the PT usually changes as well. An unchanged PT should be explicitly maintained. The report should also explain its valuation methodology, confirm or change the rating with a clear rationale, and connect the results to the investment thesis.